**Q: What is Craft on the Claude Marketplace?**

Craft is a plugin listed on the Claude Marketplace at claude.com/marketplace/plugins/craft, where it carries the tagline "Notes & second brain". Its listing names three things a user can do directly from Claude: create structured documents, manage tasks and build a personal knowledge base. The page includes an "Add to Claude" link and a list of the tools the plugin provides. In the listing's own words, users can "Create beautifully structured documents, manage tasks, and build a personal knowledge base - all directly from Claude."